**A guided tour of the machine behind Agent Skills**

The tour has three stops: the agent configuration, the agent's virtual machine, and the internet beyond it.

*Stop one: the agent configuration.* Three things are set up here side by side. They are the core system prompt, the equipped Agent Skills (packages of instructions, code and reference files), and the equipped MCP servers.

*Stop two: the virtual machine.* Skills run in a code execution environment where Claude has filesystem access, bash commands and code execution. The machine offers Bash, Python and Node.js, and its file system holds each Skill as a directory. On the Messages API, you list each Skill's `type` and `skill_id` in `container.skills` and include the code execution tool, because its container is where the Skills run. The directories vary in shape:

```
skills/nda-review/   SKILL.md
skills/bigquery/     SKILL.md  datasources.md  rules.md
skills/pdf/          SKILL.md  forms.md  reference.md  extract_fields.py
skills/docx/         SKILL.md  ooxml/spec.md  ooxml/editing.md
```

The first has one file, the second adds Markdown references, the third mixes references with code, and the fourth nests files in a subdirectory. A `scripts/` folder is another usable subdirectory.

Claude, on a supported model such as `claude-opus-5-5`, moves through these directories with the bash commands you would type on your own computer. When a user's request matches a Skill's description, Claude reads that Skill's `SKILL.md` from the filesystem with bash. Before that read, the body of the file is absent from the context window.

*Stop three: the internet.* Equipped MCP servers connect to remote MCP servers located elsewhere on the internet. Skill contents, by contrast, sit in the virtual machine's own file system.